MCP's Governance document, the Model Context Protocol project's core governance text, is amended through a three-step route. First the Governance Working Group reaches consensus to recommend the change. Next a Lead Maintainer proposes it. Finally the amendment procedure applies. The working group's part in this route is to recommend, while the formal proposal belongs to a Lead Maintainer.